**Keeping mid-conversation tool changes alive through a summary**

Tool changes made in mid-conversation system messages (`role: "system"` entries in `messages`) can outlast compaction, a Claude API beta (`compact-2026-09-04`) supported on claude-sonnet-5-6 among others. Three steps are needed:

1. Add the `inline-tools-2026-09-15` beta header to the compaction request.
2. Return the resulting block without modifying it.
3. Repeat the header on each request containing the block.

Should the record be absent from the block, the API raises no objection to the block yet applies no changes, and they need restating. The record lives in the `tool_changes` field.